A tutoring agency keeps its tutors' free hours in its own database. Kenji, who maintains it, wants to push those hours to Zoom's booking tool, change them and remove them. He needs the permission for each step.

These are the Zoom Scheduler availability endpoints. The Zoom plugin in Anthropic's `knowledge-work-plugins` repository lists a granular OAuth scope, a permission string for a given API endpoint, for each of the five:

| Endpoint | Scope |
|---|---|
| Get availability | `scheduler:read:availability` |
| Patch availability | `scheduler:update:availability` |
| Insert availability | `scheduler:write:availability` |
| Delete availability | `scheduler:delete:availability` |
| List availability | `scheduler:read:list_availability` |

Every one is also available with an `:admin` suffix, as in `scheduler:write:availability:admin`. Patch maps to the verb `update` and insert maps to `write`. Listing has its own resource name, `list_availability`, so Kenji should add that scope separately from the one for "Get availability".